# Troubleshooting Claude's voice mode

These entries cover voice mode, the beta feature for talking aloud with Claude on mobile, in Claude Desktop, and on the web.

**Claude began answering before I had finished.**
In hands-free mode, the default, Claude listens all the time and replies at natural pauses. It is designed to cope with those pauses without cutting in. If it interrupts anyway, just resume speaking. Claude will stop and listen.

**Claude can't pick out my voice from the noise around me.**
Use push-to-talk mode instead. There you keep a button held for as long as you speak and release it when you are done, so you decide when Claude is listening. It is the more dependable choice on busy streets, in crowded rooms, or near other people's conversations.

**Claude answered my question but is still in voice mode.**
On the web and in Claude Desktop this is the expected behavior. Voice mode stays active until you click "Stop" in the lower right corner of the chat window.

**I can't find Claude Fable among the models.**
Claude Fable is not currently available in voice mode.

**A model I expected is not offered.**
Voice mode can draw on the same Claude models as text chat, which lets it handle harder questions as well as quick ones. Which of those models you can use follows your plan, so check what your plan includes.